An IT lead at an architecture firm wants the Claude desktop app set up the same way for all staff. Her usual route is to push a configuration through the company's device management system, and the team that runs it has a two-week queue.

Anthropic's claude.com changelog describes another route. Owners of an organization can now set the most-used Claude Desktop settings from Organization settings, and no device management push is needed. If she holds the Owner role, she can make the change in Organization settings herself.

Two limits apply. The announcement covers the most-used Desktop settings, so she should check that the ones she needs are among them. Managing Desktop settings is also in beta, on Claude Enterprise.